**`billing_detail_updated` and `billing_emails_updated`**

`billing_detail_updated` is a Claude Compliance API activity type recording that one of the organization's billing details changed. That covers a value being set or removed, and a change proposed by Anthropic being accepted or declined. The activity does not include the value itself. `billing_emails_updated` records that the organization's billing email recipients were updated. Both types come from `GET /v1/compliance/activities`.